Hours went into polishing the backend code of a parking app's agent, and seconds went into the two-word label on its one operation: "Check spot." The developer now asks what to improve first so that the agent, running on `claude-opus-5-6`, calls the operation well.

For a custom tool in Claude Managed Agents (beta, header `managed-agents-2026-04-01`), the `description` is by far the most important factor in performance. More context makes Claude better at determining when and how to use the tool. Aim for three to four sentences per tool, and write more if the tool is complex:

```json
{
  "type": "custom",
  "name": "garage_availability",
  "description": "Returns the number of free spaces in one garage right now. Use it when a driver asks whether they can park somewhere, but not to reserve a space. The garage parameter selects which garage is checked. Street parking is not covered.",
  "input_schema": {
    "type": "object",
    "properties": {
      "garage": {"type": "string", "description": "Garage name"}
    },
    "required": ["garage"]
  }
}
```